**Directory connectors: in-product discovery**

A directory connector, meaning an MCP server listed in Anthropic's directory, can be found inside Claude through browse, search and Suggested Connectors (Claude's in-chat recommendations). It appears as a named card with a logo. A custom connector, which is added by URL, has no in-product discovery and is labeled as custom. The listing in Anthropic's directory is the only thing that makes a connector discoverable inside Claude. Listings elsewhere, including the open MCP Registry, do not.